# Decision guide: why is my Claude Code session on this model?

Claude Code 2.1.332 (November 25, 2026) changed several rules about which model a session uses and which effort level goes with it. Find the case that matches yours.

**You started with `--model default` or picked Default.** If that model isn't available, the release made Claude Code move to an older model instead of stopping with an error. In auto mode the choice is narrower, because only a model that auto mode accepts qualifies.

**You work on Microsoft Foundry and expected a step down to an early Claude 4 model.** Claude Sonnet 4, Opus 4 and Opus 4.1 have counted as retired on Foundry since this version. Step-downs stop above them. If you pin one, you get a warning that it was retired.

**You opened Claude Desktop through the Claude apps gateway.** The gateway's built-in list swapped its second model from Sonnet 4.5 to Sonnet 5.5. Claude Desktop starts on Sonnet 5.5 where a policy allows no Opus 4.6.

**A line in the footer won't go away.** The release added a footer line that stays for as long as a flagged message has your session on a different model. It remains until you pick a model with `/model`.

**You switched models from your phone or browser.** For switches made from the Claude mobile app or claude.ai, 2.1.332 began carrying over the effort level you saved for the previous model. This happens only when no level is saved for the new model.